Python, TypeScript and PHP SDKs from Anthropic changed their credential order across versions. Current SDKs follow the order of the `ant` CLI, leaving out its platform steps (Google Cloud, Claude Platform on AWS, Microsoft Foundry, Amazon Bedrock). Older releases differ: Python before 2.0, TypeScript before 1.0 and PHP before 1.0 try the active profile before Workload Identity Federation. TypeScript before 1.0 also puts a `default` profile ahead of federation.